Supplying only the tool results is not enough when PHP code takes over a turn of the Claude SDK's beta tool runner. Taking over flags the state as mutated, so the runner skips its automatic append for that one turn. The application therefore provides the assistant message, built from `$message->content`, followed by a user message containing its own `$toolResults`. Both are arguments to a single `pushMessages()` call:

```php
$runner->pushMessages(
    ['role' => 'assistant', 'content' => $message->content],
    ['role' => 'user', 'content' => $toolResults],
);
```